**Q: `state/ledger.jsonl` from agentpolicy is just a log, so I can rotate it like my other logs, yes?**

No, never rotate, truncate or move it. In the openshell-policy reference of anthropics/claude-quickstarts the ledger is state. Stops, breaker counts, which proposals were decided and which sandboxes agentpolicy made are all read from `state/ledger.jsonl`. If part of the file goes, any stop recorded in that part is no longer in force, and every sandbox whose record went is replaced at its next work item, `/workspace` included. Back the file up and ship copies of it instead. `agentpolicy status` prints which file is in use.